The platform team at a robotics maker already backs up and monitors its own servers, and it wants its firmware-testing agents and their run history alongside everything else. Its stopgap is a homegrown agent loop with a database of past runs.

Self-hosted Claude Managed Agents, launched on November 12, 2026, matches that goal. With it, an organization runs the whole Managed Agents service on its own infrastructure and stores agents, sessions, and session history there. That goes further than self-hosted sandboxes, where the organization does not run the whole service.

Model calls are handled separately: the server sends model requests to the provider that the organization chooses, which is Anthropic by default. To request access, the team contacts its Anthropic account team.